**Preflight check: which automatic caching setups does the Claude API reject?**

*Writing a validator for our request builder. List, please.*

A top-level `cache_control` field, which enables automatic prompt caching, produces a 400 error in three situations:

1. The last block carries its own explicit `cache_control` with a different TTL (cache lifetime), for example `"ttl": "1h"` on the block and the 5-minute default at the top level.
2. The request already has 4 explicit block-level breakpoints, leaving no slot for the automatic one.
3. The request goes to Amazon Bedrock (`bedrock-runtime`), where explicit breakpoints must be used instead.

Your validator should let two nearby cases pass. A matching TTL on the last block makes automatic caching a no-op, and an ineligible last block makes the system silently look backward for an eligible one.